While preparing a first release of prototype code, a working group member notices that a passer-by could mistake it for an endorsed part of the Model Context Protocol (MCP), since it lives in the official GitHub org. SEP-2133, the MCP extensions proposal created 2025-01-21 that has reached Final status, sets two labeling rules for experimental extensions, meaning optional protocol additions that are incubating and not yet officially accepted. First, the repository MUST clearly state that it is experimental and non-official, and the README is the example location given, so that nobody confuses it with an official extension. Second, any package published from it MUST have a name that plainly shows its experimental status. She therefore adds the README notice and picks a package name that signals the status. SEP-2133 is a historical record; the current specification is authoritative.